Lucía leads tooling at a marketing agency that already keeps its shared Claude add-ons in a company catalog. She wants a small reminder script to run in everybody's sessions and would like to ship it the same way.

Claude Desktop on 3P (third-party) lets an administrator deliver a hook, which runs at a set point in a session, inside a plugin. Lucía puts the hook in the plugin's `hooks/` folder or manifest. She then adds the plugin's marketplace to `allowedPluginMarketplaces` with `installationPreference` set to `"required"`. Once Claude Desktop has fetched the marketplace, the hooks run in each session, from its first message at the latest.

This route can be overridden. In a local Code session, a user can turn the hooks off with `disableAllHooks` in their own or a project's Claude Code settings. A hook that must stay on belongs in Claude Code managed settings.